Two teams at a diagnostics lab share one Claude API organization. One summarizes patient results; the other writes recruiting emails and blog posts that involve no health data. The lab is about to enable HIPAA readiness for the first team, and the second asks whether its own calls can be exempted.

A single organization cannot serve both HIPAA and non-HIPAA workloads. HIPAA readiness is enforced at the organization level, so it applies to the marketing and recruiting calls too, and those might receive `400` errors. One example is a request carrying the `thinking-display-titles-2026-12-01` beta header for thinking titles, which returns a `400` error in a HIPAA-enabled organization.

The lab should use a separate organization for workloads that do not require HIPAA readiness and move the recruiting and blog tools there.